The maintainer of an open-source C parser has stopped reading his static analyzer's noisy output and has no time to write a fuzzing harness for every entry point. The Claude Cookbook vulnerability detection agent, published April 22, 2026, shows another route using the Claude Agent SDK in Python: a four-stage pipeline of threat model, find, triage and report.

The threat model runs as one multi-turn `ClaudeSDKClient` session, a bootstrap followed by an interview, and writes `THREAT_MODEL.md`. The other three stages are one-shot `query()` calls. Find hunts memory-safety bugs, triage verifies and scores them, and report converts them to JSON. Claude Code's built-in file tools (`Read`, `Grep`, `Glob`) do the exploration of the code. The notebook uses `claude-opus-4-7` and ships `canary.c`, a small file with planted bugs for an end-to-end trial. Pointing it at any real target requires authorization to assess that code.